**Worked example: Claude Code on Amazon Bedrock works in the terminal but not in VS Code**

A developer has configured Claude Code to use Amazon Bedrock and sees `Could not load credentials from any providers`. That is Bedrock's form of a credential error that each supported cloud provider reports in its own words. Google Cloud's Agent Platform says `Could not load the default credentials`, and Microsoft Foundry says `ChainedTokenCredential authentication failed`. In all three cases the likely explanation is a provider CLI that isn't authenticated in the current shell.

She begins in the terminal by testing whether her AWS credentials are valid:

```bash
aws sts get-caller-identity
```

The check shows a credential problem. She sorts it out, and Claude Code then works from the terminal.

Next she opens the Claude Code extension in VS Code, where the credentials still fail to load. The split between terminal and editor points to a different cause: the IDE process likely never inherited her shell environment. The JetBrains extension can fail the same way, and so can the other two providers. She has two remedies:

- Put the provider environment variables in the IDE's own settings.
- Start the IDE from a terminal in which those variables are already exported.

She closes VS Code and relaunches it from her working terminal, and the extension loads the credentials.

Had neither remedy worked, her next stop would have been https://github.com/anthropics/claude-code/issues, to search the known issues or file a new one stating her operating system, the install command she ran, and the complete error output.